An office manager at a small architecture firm keeps project files in folders on her laptop and tracks the rest of her work in a handful of work apps. She wants an assistant that can open those files itself, change them, and carry a job through several steps while she handles other things.

Claude Cowork fits that description. It is a version of Claude that reads and writes files on the user's computer, so it can work with the documents where they already sit. It also uses the user's connected work apps, and it runs multi-step tasks on the user's behalf.

For the office manager, those three abilities cover her three wishes: access to the files on her machine, use of the work apps that she has connected, and a task run across multiple steps for her.